**Decision guide: what to clean up before starting a restored self-hosted Claude Managed Agents server**

After the restored database has been swapped in, answer these questions while the server is still stopped. The SQL runs against the restored database: on Kubernetes, connected to `<database>` as `<role>` from the server's connection string, and on Docker Compose, through `psql` in the `postgres` container from the old release's Compose directory.

**Was a vault credential replaced or removed after the backup?** If so, go to the service that issued it and revoke the earlier credential. The backup contains the secrets of that moment, and the server can use them from the time it starts.

**Was the key that signs workers' tokens replaced after the backup?** If so, delete the restored copy, and the server generates a new key at startup:

```sql
DELETE FROM store_config WHERE key = 'worker_token_key';
```

**Which release produced the backup?** For a release earlier than 0.20.0, the two remaining items don't apply. A backup from 0.20.0 or later can contain work that restarts together with the server, so handle both first:

- *Scheduled deployments.* These follow the schedules stored in the backup, regardless of any later archiving, pausing or editing. To prevent that, pause all of them and keep the returned IDs:

  ```sql
  UPDATE deployments SET paused = TRUE, next_run_at = NULL
    WHERE archived_at IS NULL AND NOT paused RETURNING id;
  ```

- *Dynamic workflow runs.* Each run that was open at backup time is resumed and can repeat its actions. Use `cma-server sched` while no server is running to list the runs and end those that must not continue.